**Q: Code review note says our `billing_policy` requests are missing a beta flag. Which flag, and how settled is this feature?**

The reviewer means the Linked billing beta header, whose value is:

```
user-profiles-billing-2026-10-01
```

On the Claude API, only requests that send `billing_policy` need it. Your other requests can go without.

As for stability, Claude Platform OAuth, which includes Linked billing, is a Beta Service: prerelease software offered under your agreement with Anthropic, such as the Commercial Terms of Service, and the Service Specific Terms. Endpoints, parameters and behavior can change while the beta runs, and it might not be suitable for production use.